**The retryable-failure `EXIT` trap**

This trap turns a failing command in a shell `spawn-runner` hook into exit 1, which stays retryable, where a status of 2 or higher would block the session. The hook starts on-demand runners in Claude Code self-hosted environments (public beta on Team and Enterprise plans). Place these lines directly below the `#!` line, above anything that can fail:

```bash
set -e
PERMANENT=; permanent() { printf '%s\n' "$*" >&2; PERMANENT=1; exit 2; }
trap 'rc=$?; [ "$rc" -eq 0 ] || [ -n "${PERMANENT:-}" ] || exit 1' EXIT
```

To test it, add a nonexistent command such as `no-such-command` directly below the `trap` line, run the hook from your shell, check that `echo $?` prints `1`, and remove the line.